Deleting the memory and redacting its versions are the two steps for removing a secret from a Claude Managed Agents memory store (public beta), a collection of text files that persists across sessions. The memory (`mem_...`) is the file in which the key or token was written. The memory versions (`memver_...`) are the immutable snapshots made on each mutation of that file. Cleanup covers both: delete the memory, and redact every version that the secret affected.